Users who need onboarding, or guidance on how the Markifact plugin's workflow runs, have a component dedicated to that purpose. It covers finding and running marketing operations, choosing connections and accounts, and working with files. Within Facebook Ads by Markifact, a plugin listed in the Claude marketplace, this component is called `getting-started`.